Share chats and Share cloud sessions are two Claude Enterprise settings in Organization settings that together control sharing of certain conversations in unified Claude, the experience that merges chat and Cowork. A conversation that used its sandbox can be shared only when both settings are on. Turning on one of them and leaving the other off isn't enough for such a conversation.